Testing an MCP tunnel locally on Claude Platform, where the feature is in research preview, takes three containers in the quickstart. Two of them make up the tunnel stack: the proxy, named `mcp-proxy`, and the `cloudflared` container. A third gives Claude something to call, the sample MCP server named `hello-mcp`. All three carry `restart: unless-stopped`, and all three are declared as services in a single Docker Compose file, `docker-compose.yaml`.